Sesh Nalla, VP of engineering at Datadog, suggested that dark factories, where agents keep working without humans on the virtual factory floor, might not be the stopping point. His statement was conditional: "If agents can build software autonomously inside factories with this kind of discipline, maybe we don't need to stop at dark factories." The discipline he meant is that of Temper, Datadog's specification-verifying kernel. Software built this way, he said, starts to feel like an organism that can be grown, cultivated and evolved through feedback, selection and adaptation.